Four Slack channels at a craft brewery use the same Claude Tag Bundle, and one of them, for a discontinued seasonal ale, is being retired. The developer worries that clearing it will break the other three, and feels safe about everything else because the API response for the channel looks sparse.

The worry is aimed at the wrong thing. Removing a channel deletes its Bundle attachments, while the Bundles themselves and their contents survive. The real exposure is configuration that the Claude Tag API doesn't show: the channel's own lists of plugins, skills, and channel managers are deleted too. Since a removal can't be undone, the developer should look over the channel in claude.ai before sending the delete request. The Claude Tag API is in beta and offered to Claude Enterprise organizations only.